**Context editing as curation**

Context editing gives developers on the Claude Platform runtime control over which parts of a growing conversation history reach Claude. The feature is in beta, and it works selectively: specific content is cleared while the rest stays. Lower cost and staying within limits are two of its benefits, but its purpose goes further. Context is a finite resource with diminishing returns, and content that has become irrelevant degrades the model's focus. Context editing lets a developer actively curate the material Claude works from as the conversation gets longer.